Show scripts at a planetarium will be assembled by an agent that needs package managers and an MCP server holding the venue's schedule. The developer wants networking kept limited while those two things remain allowed.

In Claude Managed Agents, this is set on the environment, the object that a session refers to through `environment_id`. Its `config` pairs `type: "cloud"` with a `networking` object. The TypeScript SDK call takes that config together with a `name`:

```typescript
const environment = await client.beta.environments.create({
  name: "my-dev-env",
  config: {
    type: "cloud",
    networking: { type: "limited", allow_package_managers: true, allow_mcp_servers: true },
  },
});
```

Setting `type: "limited"` selects limited networking, and the two boolean flags allow package managers and MCP servers. Creating an environment in code suits cases where programmatic provisioning is necessary. The recommended route is a version-controlled definition file synced with `ant apply`.